**Claude in a seat set's `from` list**

In the Claude Approvals policy file, `.claude/approvals.yml`, a seat set's `from` list names the accounts that count toward that set. The list can include Claude, for example through `bots`, `everyone`, or `bot:claude`. If it does, and every applicable verdict says `approves`, Approvals can count Claude toward the set. The **Claude Approvals** check can then pass without human review.

```yaml
verdict: { claude: approves, seats: [{ count: 1, from: everyone }] }
```

In this verdict, Claude can be the one account that fills the set.